Three mistakes produce the same Claude API failure when you reply to a response that mixes server tool calls with client tool calls. You might omit `tool_result` blocks entirely, skip some of the client `tool_use` IDs, or put other content ahead of the results. Each one fails before the request can reach the unresolved-server-tool error, and what you get is the client tool error:

```text
`tool_use` ids were found without `tool_result` blocks immediately after: toolu_.... Each `tool_use` block must have a corresponding `tool_result` block in the next message.
```